**`docker compose up -d` during a provider change**

`docker compose up -d` replaces the usual restart when you switch the inference provider of a self-hosted Claude Managed Agents server on Docker Compose and supplying the credential changed `.env` or `docker-compose.yml`. A restart doesn't reread those two files. The command belongs to the third of four steps: the provider's `inference:` block goes into the settings file, the server gets the credential, the servers restart, and you check the provider.

```bash
docker compose up -d
```